**Channel member edits set to Block**

**Channel member edits** is a Claude Tag setting that an Owner or a Claude Tag admin can set to **Block** for a channel, a workspace, or all of Slack. Under **Block**, Claude declines to change **How Claude participates** (the setting for when it replies in a channel) when anyone asks in Slack, and channel members can't change it on the channel's Configure page. Two routes stay open: Owners and Claude Tag admins can use Claude Tag admin settings, and a channel manager can use the Configure page of a channel assigned to them.